**What is the Polywhaler plugin I saw in the Claude marketplace?**

Polywhaler is a plugin for researching the large trades, called whale trades, behind prediction markets. It covers two markets, Polymarket and Kalshi. After you connect it, Claude can do three main things: look up whale trades on those markets, see which wallets placed them, and read Polywhaler's own analysis of that flow of trades. Its Claude marketplace listing describes it as "Whale trades, trade scores and Smart Money rankings for Polymarket and Kalshi, so Claude can research prediction market flow for you." The scores it reports are algorithmic estimates from public trading activity, and Polywhaler states that they are not financial advice.